**Q: If I ask for March only, can `last_activity_date` come back as some day in February for someone who was busier then?**

No. In the Claude API's List User Activity endpoint (`GET /v1/organizations/analytics/users`, for Claude Enterprise organizations), `last_activity_date` never falls before the start of the window. With `starting_date` and `ending_date` (date-range rollup mode), the value is the user's latest active UTC day counting from `starting_date`, which is included, up to `ending_date`, which is excluded. For March 2026 you would send `starting_date=2026-03-01` and `ending_date=2026-04-01`. When you request one day with `date` (single-day mode), the field simply equals that date. It is left out of the response while last-activity reporting is not enabled for the organization.